**Deciding which headers a hand-written client should support**

Rafael is writing a thin HTTP wrapper so that his company's in-house tools can fetch their agent jobs from Claude Platform. He has been copying header lines from colleagues' shell snippets and wants to know which ones the call really accepts.

For the List Deployments endpoint of the Claude API's Managed Agents beta, `GET /v1/deployments`, there are three optional headers:

- `anthropic-version`, a string
- `anthropic-beta`, an array of beta names
- `anthropic-workspace-id`, a string

Anthropic's example requests set `anthropic-version: 2026-10-21` and `anthropic-beta: managed-agents-2026-04-01`, and the example for Claude Platform on AWS also sends `anthropic-workspace-id`. Rafael gives his wrapper an optional argument for each of the three, and makes the beta argument a list because `anthropic-beta` takes an array.